Every customer of Farah's airline support bot types something different, so she decided there was no repeated content for Claude on Amazon Bedrock to reuse. Yet each request also carries the same long set of instructions and the same list of tools.

Those fixed pieces are what prompt caching suits best. A cache point, written `{"cachePoint": {"type": "default"}}`, tells Claude to cache the work done for everything before it, and it is not restricted to user messages. It can also be added to system prompts and to tool definitions.

These two locations are the most common and most valuable caching opportunities, because system prompts and tool lists rarely change between requests. Farah can append a cache point to the end of her `tools` list and her `system` list. The usual rules still hold: at least 1024 tokens, identical content, and a cache that lives for 5 minutes.